An exception on the line that builds the SDK client and a 403 from the server look unrelated, but on Claude Platform on AWS one setting can lie behind either. The construction-time throw, with no request sent, is what an absent value produces (an absent region does the same). The 403 means the call arrived, and an incorrect value is one suspect, alongside a missing IAM action. The setting in both cases is `workspace_id`, which selects the Claude workspace.